The audit rights item in the DPA checklist of Anthropic's compliance-check skill (legal plugin) verifies that a Data Processing Agreement lets the controller conduct audits and inspections or accept third-party audit reports. The skill lists as a common issue an agreement with no audit rights, or with audit rights only via third-party reports, and names the risk as being unable to verify compliance. Its standard position in that case is to accept SOC 2 Type II plus a right to audit upon cause. The skill does not provide legal advice.